Priya has inherited an old OpenUI5 app from a colleague who left her logistics firm, and she wants tooling that helps bring the whole thing up to date. The claude.com plugin marketplace lists one built for this job: UI5 Modernization, which its listing describes as "a complete toolkit for modernizing SAPUI5 and OpenUI5 applications." Her app qualifies, because the plugin covers both SAPUI5 and OpenUI5.

The toolkit has two parts. A structured five-phase workflow upgrades the app end to end, and 19 specialized fix skills, which are invoked individually as slash commands, target specific UI5 linter rule categories. To begin, Priya needs a UI5 project with `ui5.yaml` and a clean git working directory. She then starts the full workflow with:

```
/modernize-ui5-app
```